**Getting both a smaller upload and a cached prompt**

Two separate costs come with a long Claude API conversation: uploading it and having the model reprocess it. Storing the conversation server-side with the message threads beta (`message-threads-2026-08-12`) handles the upload only; the prompt is not cached for you. To skip the reprocessing too, every call, whether it creates or continues the thread, needs `cache_control`. One Python approach puts it in settings shared by all requests:

```python
fixed = {"cache_control": {"type": "ephemeral"}}
first = fixed | {"system": system, "messages": history, "thread": {"type": "create"}}
later = fixed | {"messages": [new_message],
                 "thread": {"type": "continue", "previous_message_id": previous.id}}
```